**Is on-demand compaction available outside the Claude API?**

*We reach Claude through cloud providers, partly via Bedrock's `bedrock-runtime`. I assumed betas like on-demand compaction were first-party only. Are we out of luck?*

You can use it. On-demand compaction, which has Claude summarize a conversation when your application requests it, is offered in beta on the Claude API, Amazon Bedrock, Claude Platform on AWS, Microsoft Foundry, and Claude Models on Google Cloud in both its Anthropic managed and Google managed forms. The beta identifier is `compact-2026-09-04`. For Amazon Bedrock's `bedrock-runtime`, two details apply: access goes through the InvokeModel API, and you send the beta in the request body.